`claude --debug-file <path>` starts Claude Code so that you can read startup warnings in the debug log, which Claude Code keeps only in debug mode. Run it from your shell, then open the file at that path:

```text
claude --debug-file <path>
```

The log is the second place to look in an interactive session. Check below the startup banner first, where some permission-rule warnings appear as rows, such as `⚠ Deny rule Bsh matches no tool · check for typos`.